Anthropic's create-cowork-plugin skill, which builds Claude Cowork plugins through conversation, carries a rule labeled "Nontechnical output". It instructs Claude to keep all user-facing conversation in plain language and to frame everything in terms of what the plugin will do. Implementation details such as file paths, directory structures and schema fields are not to be exposed unless the user asks for them.